**Q: My code builds one request body and uses it first to count tokens, then to call the Messages API. I've been stripping out the customer billing field before counting, since I figured the counter would reject it. Is that step necessary?**

You can drop it, provided the token counting request carries the `user-profiles-billing-2026-10-01` beta header. With that header, the Claude API's token counting endpoint (`/v1/messages/count_tokens`) accepts `billing_policy` and then ignores it.

`billing_policy` belongs to Linked billing, the beta feature that lets you choose per request whether you or a linked customer's Claude organization pays. Leave the field in place when you count tokens, and make sure your counting call sends the beta header along with it.